**An empty file list right after a session ends**

A delay of 1-3 seconds can pass between a session going idle and its output files being indexed. In Anthropic's Sentry triage quickstart, built on Claude Managed Agents, the agent saves `TRIAGE_REPORT.md` under `/mnt/session/outputs/`, and the Files API picks up that directory without extra steps. An empty result immediately after a run may therefore be lag, and `run_now.py` handles it by asking again a few times. When those attempts also return nothing, the quickstart's advice is to read the streamed transcript to see if the report was ever written.